**Case comparison: three companies and one retention setting**

Larch, Teal and Osprey each serve Claude to customers and offer them Enterprise Frontier Safeguards (EFS), which is in beta. All three want the same safeguards for their engineers and analysts, so each creates an internal organization: a separate organization for staff use that can get EFS under the same EFS terms. Each customer-traffic organization has Legacy zero data retention (Legacy ZDR) across the whole organization.

**Larch created the organization, then accepted the terms.** Legacy ZDR was not copied. The copy depends on the EFS terms being accepted before the internal organization is created.

**Teal got the order right, then configured too soon.** The Verification Portal said it would copy ZDR. While waiting, an admin set up a customer-managed key in the new organization, which stopped the copy. Setting up EFS there, or turning off Anthropic Human Review, would have had the same result, since all three actions have to wait until Legacy ZDR is on.

**Osprey accepted the terms first and left the new organization alone.** Its engineers asked to send a few trial prompts, and the admin declined, because anything sent from the new organization before Legacy ZDR turned on would be retained. Osprey's other organizations were unaffected by the wait. Once Legacy ZDR was on, the admin set up EFS in a new workspace of the internal organization.

| Company | Terms before creation? | Early changes? | Legacy ZDR copy |
|---|---|---|---|
| Larch | No | None | Not made |
| Teal | Yes | Customer-managed key | Stopped |
| Osprey | Yes | None | Completed |